**I'm building a chat app on the Claude API and just stick `cache_control` on the last block of every request. That block is new each time, so am I getting any cache hits?**

Yes, provided each turn appends fewer than 20 blocks. Earlier conversation content stays unchanged, so when the newest block has no entry, prompt caching searches backward (up to 20 positions) and reaches the entry your previous request wrote.

Here's how it plays out. Turn 1 has 10 blocks with the marker on block 10, and an entry is written there. Turn 2 has 15 blocks with the marker on block 15. Nothing exists at 15, so the search walks back and hits at block 10. Only blocks 11 through 15 are processed fresh, and block 15 gets a new entry.